**Trial versus paid subscription lists in Zoom Commerce**

A Zoom partner's trial subscriptions and its paid subscriptions come from two separate endpoints of the Zoom Commerce API, both relative to `https://api.zoom.us/v2`:

```http
GET /commerce/trials
GET /commerce/subscriptions
```

The second line lists paid subscriptions. The first lists trial subscriptions, and the rest-api skill of the partner-built Zoom plugin for Claude, found in anthropics/knowledge-work-plugins, gives its operation ID as `getAllTrialSubscriptions`.